On a cash flow statement, aggregated figures are separated from line items by bolding them. Three of the named rows concern operations: Cash Generated from Operations Before Working Capital Changes, Total Working Capital Changes and Net Cash Generated from Operations. The other three are Net Cash Flow from Investing Activities, Net Cash Flow from Financing Activities and Closing Cash Balance. This non-exhaustive list for the Cash Flow Statement tab belongs to the 3-statement-model skill in Anthropic's GitHub repository anthropics/financial-services.